**We lock everything down and allow tools one at a time. I allowed the attachment download tool for Gmail, but Claude still can't grab files. What did I miss?**

Most likely `get_message`. When the `toolPolicy` for Google's Gmail MCP server in Claude Desktop sets the wildcard `"*"` to `"blocked"` and then allows tools by name, you have to allow both `get_message` and `download_gmail_attachment`. The `get_message` rule applies to downloads too, and the stricter of the two rules decides, so leaving either tool under the blanket block stops the download. The `download_gmail_attachment` tool is added by Claude Desktop 19.56994.0 or later on third-party inference, for a Gmail server defined in `managedMcpServers`, so confirm the app version as well.